Priya has built a small server that gives a language model tools for looking up warehouse inventory, and she has written ten test questions in an XML file. She wants a model to attempt them using only her tools.

For an MCP server like hers, the mcp-builder skill in Anthropic's anthropics/skills GitHub repository provides an evaluation harness, `scripts/evaluation.py`. It has a single positional argument, `eval_file`, which is the path to the evaluation XML file. The flags `-h`, `-t`, `-m`, `-c`, `-a`, `-e`, `-u`, `-H` and `-o` appear as optional in its usage line:

```
usage: evaluation.py [-h] [-t {stdio,sse,http}] [-m MODEL] [-c COMMAND]
                     [-a ARGS [ARGS ...]] [-e ENV [ENV ...]] [-u URL]
                     [-H HEADERS [HEADERS ...]] [-o OUTPUT]
                     eval_file
```

Priya picks the flags that describe how to reach her server and puts her file's path last. Running the script with `-h` shows the help message.